**Worked example: a bakery inventory tracker on Base44**

Anthropic's case study of Base44, an app builder for people who don't code, gives this sample prompt: "build me an inventory tracker for my bakery". The steps below trace how such a request moves through the platform.

1. **The prompt is routed.** Base44 runs a multi-model pipeline, into which it integrated Claude via API in just a few hours. The system routes prompts to Claude for initial app scaffolding, UI design and code generation.

2. **The baker accepts or changes the model.** Smart routing, Base44's automatic model selection, uses Claude for starting new apps and refining interfaces. The baker retains full control to override that default and choose a model directly. Many users select Claude manually.

3. **A first version appears.** According to the case study, a description like this becomes a working app with proper data models and user flows, a polished interface, and modular code that properly uses hooks, context and providers.

4. **The baker iterates by talking.** Refining and debugging happen through natural conversation with Claude.

5. **Larger additions get planned.** For a complex feature, Claude can help break it down or write product requirements. The case study calls these meta-tasks.

On timing, the case study reported that Claude's "first draft" capability reduced the path from idea to working app from multi-day development cycles to same-day deployment, which it describes as going from weeks to hours.